# Why a Claude Fable 5.2 conversation should only grow at the end

Adaptive thinking is always on in Claude Fable 5.2, and the model's reasoning comes back in `thinking` blocks. Each block is valid only against the `system` prompt, `tools` and messages that preceded it. If any of those changes, a Messages API request that returns the block fails this prefix check with a 400 error. Code that assembles its own `messages` array therefore treats history as append-only, adding new material after the old and never rewriting it.

The practice starts with the first request, when `system` and `tools` are frozen for the session. Later adjustments travel as mid-conversation system messages, which are `role: "system"` entries appended to the history on the platforms that offer them. Context trimming belongs on the server, through compaction or context editing. Every `thinking` block goes back unmodified on every turn, empty blocks included.

Two everyday needs fit this pattern. The first is a mandatory tool call. Claude Fable 5.2 rejects forced `tool_choice`, so an instruction asks for the tool. That instruction ordinarily sits in the `user` turn, but when the application depends on the call, it moves to a mid-conversation `role: "system"` message where the platform supports one. The second need is a change of effort, the setting for how deeply the model thinks. A per-message effort `role: "system"` message makes that change and preserves prompt cache hits, and it replaces editing `output_config.effort` between requests. Per-message effort is in beta and exists only on some platforms.

An append-only history does not make reasoning portable to older models. When a router or fallback hands the conversation to Claude Fable 5, that model proceeds without the blocks Claude Fable 5.2 wrote.